**Q: My reading is that the returns agent in single-agent-loop-kit infers the return reason from the conversation instead of always asking. Is that correct?**

Yes, with one condition. The `returns` skill in the Tamberwick Home support desk example of Anthropic's anthropics/single-agent-loop-kit repository has the agent choose the closest reason from what the customer has already said. Five values are available: `too_small`, `too_large`, `changed_mind`, `defective` and `other`. A customer who mentions that an item arrived broken has given enough to pick `defective`, and one who says they no longer want it points to `changed_mind`. The condition concerns customers who offer nothing to go on. Asking is reserved for that case, as the skill puts it: "Only ask when they gave no hint."